**Q: When Claude Code's PowerShell parser is slow, it looks like a retry kicks off while the first parser is still going. Is there a way to keep the two from running at once?**

There is a switch for this. Claude Code 2.1.333 (November 30, 2026) added `CLAUDE_CODE_DISABLE_POWERSHELL_PARSER_OVERLAP`. Set it to `1`:

```
CLAUDE_CODE_DISABLE_POWERSHELL_PARSER_OVERLAP=1
```

With that value set, Claude Code stops a slow PowerShell parser before its retry starts, so the slow parser and the retry don't run together. The setting changes the order of events: the first parser is stopped, and then the retry begins. It arrived in 2.1.333, so check `claude --version` if you are unsure which release you have.